Daniel runs a small newsletter and uses a hosted agent for multi-day research threads. He wants Tuesday's follow-up question to build on Monday's answers, even though his serverless host shuts the agent down between calls.

The Modal tier of the Claude Cookbook recipe "Hosting your agent" covers this for the Python Claude Agent SDK. A session is one conversation that the SDK writes to disk so it can be resumed. The recipe persists sessions in a `modal.Volume` mounted at `/data`, with the same `CLAUDE_CONFIG_DIR` trick as its Docker tier:

```python
volumes={"/data": sessions_volume},
```

If many sandboxes write concurrently and Volume commit-semantics issues appear, the recipe recommends swapping in a SessionStore, an adapter that mirrors transcripts to shared storage such as S3, Postgres or Redis. The Kubernetes tier and production deployments use a SessionStore too.